Which key does a reporting job need to inventory the custom roles of a Claude Enterprise organization? An organization-level key is enough if it carries `read:members`, and the job sees only that organization's own catalog. It can read and nothing more, because the Admin API offers no write access to custom roles. Apart from roles that Anthropic provisions, the definitions are made in claude.ai organization settings, at claude.ai/admin-settings.